**Q: Our backend lists events for a Bedrock Managed Agents session, and `url` on the MCP elicitation request is always null. Bug?**

It's an access rule. In the beta Managed Agents API on Amazon Bedrock, only the person who created the session can read the `url` of a URL request on an `agent.mcp_elicitation` event. All other callers receive null. Your application has to read the event while signed in as that person.

The link you then get is an `https` address of at most 8,192 bytes, with no port, user name or password. Its host is `bedrock-agentcore.{region}.amazonaws.com`, where `{region}` is the AWS Region in the gateway's `gateway_arn`. The MCP server writes the link, so handle it as untrusted content.